**Reading more than 20 deployment runs**

A plain request for Managed Agents deployment runs (beta, Claude API) yields at most 20 records. Larger pages, up to 1000 records, come from raising the `limit` query parameter of `GET /v1/deployment_runs`. To continue past one page, copy the response's `next_page` value into the `page` parameter of the following request, and stop when that value is null. The cursor is opaque, and the API responds with 400 if it is invalid or has expired.

```bash
curl -G https://api.anthropic.com/v1/deployment_runs \
    -d limit=100 \
    --data-urlencode "page=$NEXT_PAGE" \
    -H 'anthropic-version: 2026-10-21' \
    -H 'anthropic-beta: managed-agents-2026-04-01' \
    -H "Authorization: Bearer $ANTHROPIC_API_KEY"
```